**Q: New to Claude Code here. I saw Filesystem MCP in the claude-code-setup plugin's list. That's the one recommended for ordinary file handling, right?**

Not quite. The plugin's claude-automation-recommender skill describes Filesystem MCP as best for "Enhanced file operations beyond built-in tools", so it is aimed at work that goes past what the built-in tools cover. MCP (Model Context Protocol) servers extend Claude by connecting it to external tools and services, and the skill's `mcp-servers.md` reference gives three cases for recommending this one. Complex file operations come first, with batch processing as the example. File watching is another, for monitoring changes. The third is advanced search using custom patterns. The reference places Filesystem MCP in its File & Data group, next to Memory MCP.